**`enable_lid: false` in a Zoom RTMS transcript handshake**

Set to `false`, the Language Identification switch `enable_lid` makes Zoom RTMS stay on the language named in `src_language` and stops it from auto-switching. `src_language` is the handshake's fixed requested transcription language. Both controls belong to the transcript media handshake, as described by the RTMS data types reference in the rtms skill of the Zoom plugin in Anthropic's knowledge-work-plugins repository.

```
enable_lid: false
```